**After we moved to Claude Enterprise, my project in Claude Desktop has no folder attached anymore. Did the migration delete my files?**

No. When a session or project is missing its folder after Claude Desktop migrates from a cloud provider to Claude Enterprise, the files are still where they were on your computer. Attach the folder again to that session or project.

Claude may refuse the folder when you try. In that case, ask your IT team which folders are allowed, and move your files into one of them. Organizations can limit usable folders with the `allowedWorkspaceFolders` policy setting, and folders that this setting leaves out don't migrate with their tasks and projects.